**Decision guide: does the FHIR Developer agent skill fit your project?**

The FHIR Developer agent skill for Claude Code was designed for healthcare software developers and integrators working with HL7 FHIR R4, a standard for healthcare data exchange. Three kinds of need point to it. Check your project against each one.

*Are you building a FHIR-compliant REST API?* This is one of the intended uses. The skill gives Claude Code RESTful API patterns for FHIR R4, which bear directly on that job.

*Do you need to convert healthcare data to FHIR format?* Conversion is the second intended use. Among the relevant knowledge are the coding systems that the skill covers, namely LOINC, SNOMED CT and RxNorm.

*Are you implementing clinical data validation?* That is the third intended use, and the skill supplies validation implementation patterns for it.

In all three cases, the skill is aimed at people who would rather not write the code from scratch. A yes to any one question puts you in the intended audience, since the needs are alternatives and a project does not have to involve all of them.

The broader goal behind these uses is interoperability of medical data. The skill helps Claude Code connect healthcare systems in less time and with fewer errors, so an integrator linking two systems through FHIR R4 is a typical user.